**The (y)es / (n)o / (d)etails prompt of `ant apply`**

`ant apply` with file arguments does not write immediately. The Anthropic CLI (`ant` 2.18.0 or later) first prints a plan for the named Managed Agents files, then asks (y)es / (n)o / (d)etails, and only after approval creates or updates whatever differs. The question is interactive and needs a terminal. In a shell without one, the command prints the plan and exits.

```sh
ant apply agents/summarizer.md environments/cloud.yaml
```